**Rejected follow-up request in programmatic tool calling: check the container id**

If the Claude API refuses the request that answers a pending programmatic tool call, one documented cause is an omitted container id. A Go program using `AllowedCallers` has to send that id on the very next request after the pending `ToolUseBlock`. The Anthropic Go SDK takes it in the `Container` field, as a `MessageCreateParamsContainerUnion` with `OfString` set. Here `next` is the follow-up `anthropic.MessageNewParams`:

```go
next.Container = anthropic.MessageCreateParamsContainerUnion{
    OfString: anthropic.String(response.Container.ID),
}
```